A developer who has spent many rounds refining a prompt against OpenAI has probably fitted it to OpenAI in particular. Pointing the OpenAI SDK at the Claude API through Anthropic's compatibility layer means changing the base URL, key and model name, but the prompt text stays as it was written. For output quality in such a test, consider reworking the prompt for Claude, following Anthropic's guide titled Prompting best practices.